**How do I steer tone and style once the sampling knobs are gone?**

*Hi all! For our product-description generator I've always fiddled with `top_p` and `temperature` on the Claude API. Now I see they're going away. What am I meant to do instead?*

Leave them out and say what you want in the prompt. Claude API version `2026-10-21` removes `temperature`, `top_p` and `top_k`, returning a 400 error if you send them, and Anthropic's recommended replacement is to omit them and use prompting to guide model behavior. For your generator, that means describing in words the tone and style you're after. The change matters on earlier API versions too, where non-default values return a 400 error on Claude 4.7 and later models and on Claude Mythos Preview.